Two colleagues on a game studio's tools team share the same automation, which should react when Claude edits or writes a file. It works on Priya's laptop and does nothing on Tom's. The tool names are written as `"Edit,Write"`, and Tom has not updated in a long while.

The difference is the Claude Code version. In a hook, the `matcher` is the string that selects which tools trigger it. Claude Code v2.1.191 or later treats `,` in that string as a list separator, like `|`. Versions before v2.1.191 evaluate the comma as a literal character, so `"Edit,Write"` matches nothing and the hook never fires.

Tom has two fixes. He can upgrade Claude Code to v2.1.191 or later, or the team can switch to the pipe, which also works on the earlier versions:

```json
"matcher": "Edit|Write"
```